A startup is building a research assistant for travel planners on Managed Agents. The founders want to see every agent turn and where the time goes, and they have not yet picked a platform for reaching Claude.

That requirement points to OpenTelemetry tracing and narrows the choice. OpenTelemetry is a vendor-neutral standard that records work as spans, each one a step in a trace. A Managed Agents session has a span for each Sessions API request and a turn span for each agent turn.

Tracing of Managed Agents is listed as available on only three platforms: the Claude API, Claude Platform on AWS and Claude Models on Google Cloud (Anthropic managed), each on all models. Amazon Bedrock, Amazon Bedrock (bedrock-runtime), Claude Models on Google Cloud (Google managed) and Microsoft Foundry list the Messages API alone, so the founders pick among the first three.